**The grey dot in the Cowork sidebar**

A grey dot in the sidebar of Cowork, a workspace in Claude, signals that a running task needs attention. It is useful when the user has moved on to something else: while Cowork works on a job such as a bank reconciliation, the user can open a new session from the sidebar for other work and return when the dot appears.